**Every time I start working in Claude Code I end up re-explaining our team's conventions. It's getting old. Does Claude Academy teach a way around that?**

Yes, take "Introduction to agent skills". The course shows how to teach Claude Code your standards once with skills, so that it applies them consistently. That is the problem you describe: your conventions go into skills, and Claude Code works from them. This Claude Academy course is short, with 6 lessons that add up to 1 hour.